A note-taking app has a settings dropdown where users pick a Claude model, and the developer is about to grey out the "attach document" button for some choices, just in case. That is unnecessary: PDF processing on Claude Platform works with all active Claude models. The supported list:

- Fable and Mythos: `claude-fable-5-2`, `claude-mythos-5-2`, `claude-fable-5-1`, `claude-mythos-5-1`, `claude-fable-5`, `claude-mythos-5`, `claude-mythos-preview`
- Opus: `claude-opus-5-6`, `claude-opus-5-5`, `claude-opus-5`, `claude-opus-4-8`, `claude-opus-4-7`, `claude-opus-4-6`, `claude-opus-4-5-20251101`
- Sonnet: `claude-sonnet-5-6`, `claude-sonnet-5-5`, `claude-sonnet-5`, `claude-sonnet-4-6`
- Haiku: `claude-haiku-5-5`, `claude-haiku-4-5-20251001`

What the button should reflect is the page limit, which depends on the request's context window: 600 pages per request, or 100 when that window is under 1M tokens. The app can leave attachments enabled for any model above.